**Getting a 413 from the Claude API on a big payload. What's the max?**

It depends on the endpoint. The first-party Claude API enforces these maximum request sizes:

| Endpoint type | Maximum request size |
| --- | --- |
| Messages API | 128 MB |
| Token Counting API | 128 MB |
| Batch API | 256 MB |
| Files API | 500 MB |

A request over its limit gets a 413 with the error type `request_too_large`. On the first-party API, Cloudflare returns that error, so the oversized request never reaches the API servers. A 200 MB body, for example, is too large for the Messages API but is under the Batch API's 256 MB maximum. These figures are for the first-party Claude API, so check other platforms' limits separately.